**IRR, XIRR, MOIC: what rules does the lbo-model skill give for returns?**

Four rules cover returns in Anthropic's lbo-model skill for leveraged buyout (LBO) models. Cash flows need the right signs, with the investment entered as a negative and the proceeds as a positive. Excel's XIRR function, if used for the internal rate of return, needs dates that correspond to the cash flows. The IRR function instead calls for cash flows laid out in consecutive periods. MOIC, the multiple on the money invested, is defined as Total Proceeds / Total Investment. The skill counts returns calculations among the patterns that frequently cause issues across LBO models.